An independent consultant has won a project in a sector that is new to him. Larger firms would hand the background research to an in-house analyst, but he works alone and wonders whether Claude could fill that role with real industry data behind it.

The IBISWorld plugin in the Claude marketplace is presented for this purpose. Its listing says the plugin will "Turn Claude into your personal industry analyst", and it names the basis for that claim: IBISWorld's coverage of thousands of industries and 10 million data points. The analyst role, as the listing describes it, therefore rests on IBISWorld's data. The consultant can set it up from the IBISWorld page in the marketplace on claude.com by choosing "Add to Claude".